`attachment`, `geo`, `created_at` and `updated_at` are fields of the external key object returned by the Claude API's Create External Key endpoint. `attachment` is an object with a `type` field that tells whether any workspace uses the config to encrypt its data. `geo` is the data residency geo, and `us` is the only value a request can set. The two timestamps are date-time strings. The example response shows these values:

```json
"attachment": {
  "type": "attached"
},
"created_at": "2024-10-30T23:58:27.427722Z",
"geo": "us",
"updated_at": "2024-10-30T23:58:27.427722Z"
```